**Q: Where does the user land after approving a Claude sign-in? And am I limited to the single address in the creation form?**

The browser returns to the OAuth app's **Redirect URI**. For signing in with Claude (beta), that is an address in your product or on your connector's authorization server.

You enter one redirect URI while creating the app in the Claude Console, but you aren't stuck with only that one. If your product and your connector use different redirect URIs, open the app's **Settings** tab, add the other address, and click **Save changes**. Register every redirect URI that you need before publishing, because later changes can start a review and limit sign-in.